A junior equity analyst has been asked to draft a background report on a company her team is about to start covering, and she wants to know how the first and last pages should look. The initiating-coverage skill in the equity-research plugin of Anthropic's financial-services GitHub repository settles this in its output template for Task 1 (Company Research). The report begins with a header, a date and an analyst name if one applies:

```
COMPANY RESEARCH REPORT: [Company Name]
Date: [Date]
Analyst: [Your name if applicable]
```

A table of contents follows. At the other end, after the nine sections, the report closes with a source list:

```
DATA SOURCES
[List all sources with dates and URLs]
```

Each source appears with its date and URL, in line with the skill's standard of citing sources throughout. The repository says such outputs are drafts for review by a qualified professional.